Before shipping a checker for Anthropic's access records, a developer at a language learning app wants negative tests: inputs that must always fail. The Access Transparency transparency log (beta, read through the Compliance API) supplies the list for a newly fetched checkpoint, the signed statement committing to all log entries.

Required keys are derived from the keys that the Published key fingerprints table lists as signing on the fetch date. Reject the checkpoint when:

- a required key is missing from the verifier key set;
- a required key has no signature line, or its signature does not verify;
- no key is required at all, for example because the verifier supports none of the algorithms.

Useful fixtures follow directly: delete a key from the set, strip a signature line, corrupt a signature byte, and disable every algorithm. All four must end in rejection.